Kapture Browser Automation is a plugin in the Claude marketplace, found at claude.com/marketplace/plugins/kapture-browser-automation. Its job is to control web browsers, and it does so through the Model Context Protocol (MCP) using Chrome DevTools. The listing sums the plugin up in one line: "Control web browsers through the Model Context Protocol using Chrome DevTools".